**A session ended after a turn read an oversized thread**

When a turn on a self-hosted Claude Managed Agents server reads a thread whose events exceed what the server will hold in memory, the session is over. Out of the box, that threshold follows the memory limit of the container, and the server prints the effective figure at startup on its `event read limit` log line. The setting behind it is `limits.max_event_read_bytes` (environment variable `CMA_LIMITS__MAX_EVENT_READ_BYTES`), whose default of `0` selects the memory-based value.